**Configuration with no server and no profile pushes**

An organization that wants per-group policies, SCIM, SSO, and Claude in Chrome for Claude Desktop on a third-party provider (3P), without hosting a server or redeploying a profile after each edit, has an option it should assess before the others. It comes with conditions. Users sign in with an Anthropic account, which requires access to claude.ai, hcaptcha.com, and *.hcaptcha.com. Each launch depends on api.anthropic.com, and a device that can't reach it has no provider connection until access returns. The inference connection is organization-wide. This option is the Enterprise Admin Console.